The Voltn connector for Claude covers both sending and receiving files on the Voltn file sharing platform. It creates share links with precise permissions: preview only, download, password and expiration. It can also send files by email. For incoming material, it uses deposit links, which are links for requesting files from third parties.